**Q: I clicked "Create report" about forty minutes ago and my Claude smart report still isn't done. I assumed it would load like a dashboard. Is it stuck?**

Probably not. Smart reports on Claude Enterprise usually take a few hours to generate, and they can take longer at busy times, so forty minutes is well within the normal range. Claude reads a sample of transcripts in the scope you chose, groups them, attaches spend, and writes up what it found.

You'll get an email when the report is ready. Reports also appear in the "Smart reports" list in Analytics > Smart reports. Avoid creating a duplicate while you wait, because queued and in-progress reports count toward the organization's limit of 10 free reports per month.